Rhizome AI, a Claude Marketplace plugin that answers questions about the FDA, the EMA and other health authorities, also lists a dataset category called "Competitive context". According to its listing, that category includes SEC filings, patents and PTAB decisions, PubMed, and RAPS/DIA news, and it appears alongside the plugin's health authority datasets.